Song Generator, a Claude marketplace plugin made by MegaScenes, is described in its listing as a vocal arranger. It takes a person's own voice recording and mixes it with their accompaniment audio, adjusting levels along the way. The result is saved in the person's MegaScenes library. Despite its name, Song Generator has a stated limit: "It does not create speech or music from a prompt."